At the start of a semester, a 2L with four classes and exams months away wonders whether to begin quizzing herself immediately or get organized first. For a regular law student who is not in bar prep, the cold-start-interview skill of the law-student plugin in Anthropic's claude-for-legal repository tells Claude to suggest a plan before a drill. Its reasoning is that "Plans beat cold-drilling for a semester." The starting point it names is:

```
/law-student:study-plan
```

That skill builds a study schedule from her classes, exam dates and weak areas. It also suggests when to drill, when to outline and when to do practice exams. A student preparing for a bar exam gets different handling and is taken straight into questions.